# Admin checklist for Claude Code 2.1.354

Several changes in Claude Code 2.1.354 (December 21, 2026) waited on an admin or owner before users could benefit from them.

- [ ] **Enable the new models on Enterprise.** Claude Opus 5.6 and Sonnet 5.6 shipped turned off on Enterprise plans. After an admin turned them on, `opus`, `sonnet` and saved 5.5 picks resolved to them. The plan's default was scheduled to remain Opus 5.5 until January 5, 2027.
- [ ] **List them in the Claude apps gateway.** The gateway stayed on the 5.5 models. `auto_include_builtin_models` omitted Opus 5.6 and Sonnet 5.6, and both were refused until an admin added them under `models`.
- [ ] **Recheck `enforceAvailableModels`.** When the list allows the previous default model but not the new one, Claude Code began keeping the previous default. Earlier it took the first entry.
- [ ] **Decide on File transfers (Team and Enterprise).** An owner has to turn this on before Claude can send local files to connectors that support it or save files that connectors offer. Claude asks before the first file it sends to each connector, and saved files land in `connector-downloads` under `~/.claude/projects`. The terminal, VS Code and the desktop app support both directions; `-p` supports neither.
- [ ] **Cap Code Review by repository.** Code Review admin settings gained optional monthly spend limits, either a default for each repository or a limit for a single one, so that one busy repository doesn't use up the budget.
- [ ] **Prepare for login questions.** Where `forceLoginOrgUUID` is combined with `forceRemoteSettingsRefresh`, some sessions logged in to another organization stopped starting. Affected users run:

```bash
claude auth logout
claude auth login
```